**Questions and answers: security and scale at Augment Code**

*What does Augment Code handle on behalf of customers?*
Augment Code makes AI tools that work on enterprise codebases, using Claude on Google Cloud. According to Anthropic's case study, it processed millions of lines of code spread over hundreds of customer codebases.

*Did security play a part in the choice of Claude on Google Cloud?*
Yes. After trying multiple AI models, Augment settled on Claude on Google Cloud for three main reasons, and security was one of them. The other two were Claude's code understanding capabilities and the reliability of the infrastructure.

*How does Augment control who sees a codebase?*
The company implemented a system in which users must verify their access before viewing any codebase.

*What else supports the protection of customer data?*
Two further elements are combined with the access check: Google Cloud's infrastructure, and a certification that the case study names SOC 2 Level 2. The case study says this combination helps Augment protect customer data.

*How does Augment describe the arrangement to its users?*
Guy Gur-Ari, Augment's Chief Scientist, said, "Everything stays inside Google Cloud." In his view this makes the company's security story "very clean and simple to explain to users."